"Continue with Google" is the option on the Claude login screen that signs a person in with their Google account credentials. Clicking it opens a modal, a window on top of the login screen, where the user enters their Google email address and password. After the user clicks "Next," they are authenticated into their Claude account. The option is offered on claude.ai, the desktop app and the mobile apps.